Consider a live OAuth app whose homepage is on `example.com` and which already redirects to an address on `example.net`, with both domains proven. Adding a second callback at `auth.example.net` doesn't send the app back to Anthropic for review, because it shares a proven domain with a registered URI. The homepage's domain would qualify it in the same way. Sign in with Claude (beta) allows this review-free redirect URI addition provided that the homepage and the new URI are both on proven domains.